A decision that never takes effect, with nothing in the transcript to explain why, can happen in Claude Code even when a hook prints well-formed JSON. Start by looking at what reaches stdout first, because a shell profile with an unconditional `echo` is the usual origin of text that lands ahead of the opening `{`. Next, compare where each field is placed against the expected JSON output format. These two problems, extra output before the JSON and a field at the wrong level, are the causes to check when hook JSON has no effect.